**Testing a new model on a copy of a managed agent**

A copy of the agent is the test bed for a model change in Claude Managed Agents (beta). First use the new model's prompting guide to draft changes to the system prompt, the agent's skills and the messages you send. Then give the copy the new model, those draft prompts, your chosen model settings and your chosen advisor (a second model the agent consults). Run typical tasks on both the original and the copy, comparing results, cost and latency.